Parallelization, chaining and routing are three workflow types with a lesson each on Claude Academy, followed by lessons on agents and tools, environment inspection, and a comparison of workflows and agents. Right after that comparison comes a quiz listed at 5 minutes, the seventh of eight in the course. It is the Quiz on Agents and Workflows, which closes the "Agents and workflows" section of "Building with the Claude API".